**I've written sell-side notes for years. My read is that the market-researcher component of Claude's Market Researcher plugin delivers a finished research note rather than a single piece of analysis. Is that correct?**

Yes. In the Market Researcher plugin on the Claude marketplace, the component named market-researcher produces sector or thematic market research and packages it as a research note. According to the listing, four parts go into that work: an industry overview, a competitive landscape, a trading-comps spread of the peer set, and a thematic ideas shortlist. A trading-comps spread lays out comparable publicly traded companies side by side, and the peer set is the group of companies being compared.